**Getting the scope right before Terraform touches agents**

To manage Claude Managed Agents resources on the Claude API from the Anthropic Terraform provider, check which OAuth scopes the credential holds. A person at a terminal should sign in with the defaults left alone, since asking for admin access through `--scope org:admin` removes those defaults from the login. An automated identity that uses a federation profile has exactly one working choice for its federation rule, and a rule with `org:admin` is not it. The scope to grant is `workspace:developer`.